The console output of a food-truck menu writer puzzles its TypeScript developer. For each Claude call, the "request sent" line appears, then the elapsed time, and only afterward the "response received" line. She expected both log lines to finish before the timer reported.

This is how Anthropic SDK middleware, code that runs around each request and response, is layered. Her client was created with `middleware: [logging, timing]`. Because logging is registered ahead of timing, logging wraps timing, and timing is the inner layer. Code ahead of `next(request)` is "before" code, and code following it is "after" code. The sequence is:

1. Logging "before"
2. Timing "before"
3. Timing "after"
4. Logging "after"

The timer finishes at step 3 and the closing log line prints at step 4. Each automatic SDK retry passes through both layers again, so the sequence repeats once per attempt.